One line of code resolved an agent failure that the agent's own summaries had not explained. During an Anthropic forward deployed engineer engagement, the agent was producing wrong results and reporting only that some data wasn't available. Reading the traces revealed that an untrimmed input key made the data-fetching tool fail each time it was called. Anthropic tells this story as an example of what an observability platform catches in "Don't let infrastructure slow down your agent build" (December 14, 2026).